`pause_turn` and `tool_use` are two `stop_reason` values that call for a follow-up request when a Claude Messages API turn uses web search. With `pause_turn`, the API paused a long-running search turn, and you send the paused assistant message back unchanged. If the request enables Resumable Messages (beta), you continue with the resumption token. With `tool_use`, web search was called in the same group of parallel calls as a client tool (one your application runs). The search has not run yet; return the client tool results and the API performs it in the next request.